Assignments and §8 filings, the Declarations of Use for US trademarks, are the reason an IP register needs the record owner of each asset. Knowing who the asset matters to inside the business, for instance a brand manager or a product line, is a different question with its own answer, called the business owner. Anthropic's ip-legal plugin, in the claude-for-legal repository, asks for each one separately in the `--add` mode of its portfolio skill.